A surveyor at a mapping company insists she worked with Claude on her laptop all Tuesday, yet the internal lookup tool lists nothing for that day. The developer needs a short checklist before calling it a bug.

The tool reads the Compliance API local session endpoints at `/v1/compliance/apps/sessions/local`, and three conditions come first:

1. Capture of local sessions is tied to the Compliance API being enabled for the organization.
2. Capture applies while the user is signed in with a Claude Enterprise account.
3. Local sessions for which zero data retention (ZDR) is in effect are not returned.

ZDR shows up in two ways. Those sessions are excluded from list results, and the retrieve and messages endpoints return 404 for them. The tool should treat ZDR as one possible explanation for a 404 and say so to the person searching.